**I'm adding a line to my triage agent's system prompt so anything mentioning API usage or rate limits goes to the platform team. Seems harmless, right?**

Test it first. The Claude Cookbook Managed Agents prompt versioning tutorial (April 7, 2026), whose default model is `claude-sonnet-5-5`, tried almost exactly that rule. Its version 2 prompt sent every ticket mentioning API usage, rate limits, quotas or request volume to api-platform, ahead of any other consideration. On twenty labelled tickets, five per team, billing accuracy fell from 4/5 under v1 to 2/5 under v2. The api-platform, auth and dashboard teams each held at 5/5.

The rule was too broad. The product in that example is a usage-billed API, so billing tickets naturally mention API usage too.